**Claude 4.x and context awareness**

Claude 4.x is named among the modern AI models with significantly improved context awareness capabilities, according to Anthropic's guide "Best practices for prompt engineering for 2026" (November 10, 2025). The guide says these capabilities help address historical "lost-in-the-middle" issues, a term for cases where models struggled to attend equally to all parts of long contexts.